A Claude Messages API response whose content is nothing but a `compaction` block, the block that carries a conversation summary, is what a paused compaction looks like. It is returned when the request enabled `pause_after_compaction` on the beta `compact_20260112` edit for threshold compaction. The API generates the block and sends the message back before continuing the response, normally with its stop reason set to `compaction`.